The Canvas API of the Zoom Video SDK for Windows has the SDK render video directly to the app's window, so no YUV conversion is needed. The app gets an `IZoomVideoSDKCanvas` from a user object and subscribes it with a window handle, an aspect and a resolution. The partner-built Zoom plugin's reference in anthropics/knowledge-work-plugins shows it like this:

```cpp
IZoomVideoSDKCanvas* canvas = user->GetVideoCanvas();
canvas->subscribeWithView(hwnd, ZoomVideoSDKVideoAspect_PanAndScan, ZoomVideoSDKResolution_Auto);
```